The two `display` values for thinking on Claude Sonnet 5.6 return different amounts of text through the Messages API. `"updates"` yields only a summary of each progress update, the notes the model writes between tool calls, and works only with the `thinking-display-updates-2026-08-18` beta header. `"summarized"` yields summaries of the reasoning along with those progress updates. Claude Sonnet 4.6, Sonnet 4.5, Sonnet 4 and Haiku 4.5 use `"summarized"` by default, whereas Sonnet 5.6 returns no thinking text unless asked.